Months ago, a freelance web developer called Jonas added startup options to the shell alias that opens Claude Code, then forgot about them. Now he wants to change how Claude's commands are confined, and the tool turns him down.

Jonas is trying to change Bash sandboxing, which restricts where Claude's shell commands write and which hosts they reach. His `/sandbox` command stops with `Sandbox settings can't be changed here`, and the **Setting sources** line in `/status` lists `Command line arguments`. That entry points to the `--settings` flag, which Jonas controls himself.

The fix has two steps:

1. Remove `sandbox.enabled`, `sandbox.autoAllowBashIfSandboxed`, and `sandbox.allowUnsandboxedCommands` from the `--settings` flag in the alias. Any one of these keys set there causes the error.
2. Restart Claude Code.

Had the line listed `Enterprise managed settings`, an admin would need to change the keys.